# How to diagnose missing MCP skills with `/status` and `/mcp` in Claude Code

Use this procedure when a Model Context Protocol (MCP) server is connected to Claude Code but the skills it should serve are absent.

**Step 1: Cover the basics.** Confirm that your setup is one that supports MCP skills, check approval, and read the debug log:

```
claude --debug=mcp
```

**Step 2: Run `/status`.** Look for a **Features** row that names a variable, for example `DISABLE_TELEMETRY`. If you see one, unset the named variable so that feature flag fetching turns on, then restart Claude Code.

**Step 3: Open the connected server's page in `/mcp` and look for a Protocol row.** If the **Protocol** row is missing, confirm that the server supports MCP revision 2026-07-28 or later, and that it does so over HTTP or stdio. For a stdio server, also consider startup time. When the server takes over 3 seconds to start, change its command from `npx` to the installed program, then select **Reconnect**.

**Step 4: Look for View skills.** On Claude Code v2.1.331, the page can show a **Protocol** row and still offer no **View skills** option. Some servers don't list skills to versions earlier than v2.1.332, so update to Claude Code v2.1.332 or later.

| Where you look | Sign | Action |
| :- | :- | :- |
| `/status` | **Features** row names a variable | Unset it, restart |
| `/mcp` | No **Protocol** row | Check revision, transport, stdio start time |
| `/mcp` on v2.1.331 | **Protocol** row, no **View skills** | Update to v2.1.332 or later |